**Network access and GitHub under the unified HIPAA configuration**

Network access and the built-in GitHub integration can each open an outbound path from cloud sessions, such as Claude Code on the web. Data that leaves through either one isn't covered by the organization's Business Associate Agreement (BAA) with Anthropic. A Claude Enterprise organization that has applied the unified HIPAA configuration should therefore review its own network policy before an Owner turns on either setting.